`sales-email` is a skill in the Humantic AI plugin for Claude that writes or rewrites a sales email matched to the person receiving it. The cases it covers include first-pitch emails, rewrites of a draft, replies, follow-ups after silence, and one message to several stakeholders. It is one of seven sales skills that use the plugin's connection to Humantic AI.